A sales-tools engineer sees his live call stream start cleanly and then get cut off after roughly a minute. His logs show small incoming messages that his code has been ignoring.

Those may be heartbeats. Zoom RTMS sends `msg_type: 12`, a Keep Alive Request, and the client must reply immediately with `msg_type: 13`, the Keep Alive Response, echoing the timestamp it received:

```javascript
ws.send(JSON.stringify({
  msg_type: 13,
  timestamp: receivedMessage.timestamp
}));
```

The RTMS guide in the partner-built Zoom plugin (anthropics/knowledge-work-plugins) labels this critical: both connections, the signaling WebSocket (control plane) and the media WebSocket (data plane), require heartbeat responses, and failing to respond closes the connection. He needs the handler on both sockets. The timeouts are about 60 seconds without a response on signaling and about 65 seconds on media.